# Keeping Claude Desktop updated after blocking claude.ai

An organization leaving Claude Enterprise may plan to block claude.ai and api.anthropic.com, yet these are the default sources of the update feed for Claude Desktop on a third-party provider (Claude Desktop on 3P) when an MDM device management profile or a bootstrap server supplies its settings. There are two ways to handle this, and either one belongs before the block. One is disabling auto-update and shipping new versions through your own distribution. The other is allowing releases.claude.com and giving `updateViaUpdatesHost` the value `true`.